**Marks made in the Claude Console still count**

A customer whom you marked as eligible for Enterprise Frontier Safeguards (EFS) through the Claude Console is a marked customer, even if the API response labels the mark vaguely. When you retrieve that customer's user profile with the `platform-efs-attestation-2026-11-05` beta and read `policy_attestations` (Java, PHP: `policyAttestations`; C#, Go: `PolicyAttestations`), the Console-made mark might show the type `unspecified`. Treat that entry as a valid mark while you investigate a missing EFS status.